On the sprint board of a yacht charter marketplace, the card "retrain model on charter agreements" sits first in line. Nobody has yet written down what is wrong with the summaries that Claude produces for brokers. The developer suspects the cards are out of sequence.

They are. Fine-tuning Claude for legal summarization, meaning training it on a custom dataset, follows four steps in order:

1. **Identify errors.** Collect instances where the summaries are inadequate.
2. **Curate a dataset.** Compile those problem cases, with each original document next to a corrected summary.
3. **Perform fine-tuning.** Retrain the model on the curated dataset to adjust its weights and parameters.
4. **Improve iteratively.** Keep adding new examples where Claude underperformed.

The retraining card belongs in third place, after the error log and the dataset exist. It also depends on Amazon Bedrock, currently the only place where Claude can be fine-tuned.